**Explicit breakpoints and mixed TTLs**

Explicit breakpoints, the `cache_control` markers you place yourself in a Claude API request, are useful when parts of a prompt need different TTLs. A TTL is the length of time a cached prefix is kept. Prompt caching offers five minutes at 1.25× the normal input rate for the write, or one hour at 2×. With separate markers, persistent content like a policy manual can use the 1-hour cache, while ephemeral content like conversation history uses the 5-minute cache.